A learner studying Claude models on Google Cloud through Claude Academy finds the material in eight parts. Accessing Claude with the API is listed first, followed by two prompting parts, Prompt evaluation and Prompt engineering techniques. Next come Tool use with Claude, Retrieval Augmented Generation and Features of Claude, while Model Context Protocol and Agents and workflows complete the list. This outline belongs to the course "Claude on Google Cloud".